**Is there a setting that keeps a Claude Managed Agents workflow from making up its own workers?**

Yes, `workflows.inline_agents`. A workflow, the program that an agent writes to run many agents in phases, may define agents of its own by default. Disable that and name the existing agents that it should run instead, as in this Python argument:

```python
multiagent={
    "type": "multiagent_20261001",
    "workflows": {
        "type": "enabled",
        "predefined_agents": [...],  # at least one agent, up to 20
        "inline_agents": {"type": "disabled"},
    },
}
```

The list cannot be empty in this configuration: with no agent in it, the request is a 400. Agents in `subagents.predefined_agents` don't count, since workflows don't use the roster. The `multiagent_20261001` type needs the `managed-agents-2026-04-01` beta header, which the SDK sets, and Amazon Bedrock doesn't take it.